Tomás noticed that his team's release script, which logs in with an ordinary user account, helped a pull request reach its two required "human" approvals. The explanation lies in the group words that Claude Approvals accepts in a people list, the list of accounts in `.claude/approvals.yml` that a rule counts.

* `humans` means every person, authors included, and every machine user, which is a user account that a script or an agent drives. It excludes the `claude` account, which Claude's cloud sessions commit as.
* `bots` means every bot and GitHub App, including Claude's apps and `github-actions`.
* `everyone` is `humans` and `bots` together. It is written alone, with no brackets.
* `nobody` is also written alone, and only under `findings`.

The release account is a machine user, so it belongs to `humans`. Tomás can take it out by its login:

```yaml
seats: [{ count: 2, from: [humans, "!release-acme"] }]
```